**`agents/issue-fixer/agent.yaml`**

`agents/issue-fixer/agent.yaml` defines the agent in the sentry-autofix quickstart for Claude Managed Agents. To change the model, prompt, or tools, edit this file and re-run the setup script:

```bash
./agents/setup.sh
```

During the re-run, `ant apply` updates what changed and records the IDs in `claude-lock.json`, which the app reads. A re-run keeps the Sentry credential that the vault already has.